**`not_available` as a reversible alternative to deleting a plugin**

`not_available` is an installation setting value in the Claude Enterprise Plugins API that can withhold an organization-owned plugin reversibly. Installation settings control who can use a plugin, for the whole organization or for one group. First set the organization-wide setting to `not_available`. Then remove, or set to `not_available`, every group setting that `GET /v1/organizations/plugins/{plugin_id}/installation_settings` lists, because a group's setting overrides the organization-wide value for its members. Send these writes one after another, not in parallel.